**Q: Thinking of dropping Claude Opus 5.5 below its default effort to save money on coding tasks. What would I lose?**

Claude Opus 5.5 defaults to `medium` effort. On Anthropic's SWE-bench Pro subset it solved 92.8% of tasks at `medium` and 87.4% at `low`, so stepping down gave up 5.4 points. The saving was large: $0.12 USD per solved task at `low`, compared with $0.22 USD at `medium`.

Two notes on reading those figures. The costs are priced the way a customer is billed, and the scores come from a subset, so they can't be compared with the public SWE-bench Pro leaderboard. Whether five points are worth ten cents per solved task depends on what a failure costs you, so run both effort levels on your own tasks.